Every month a handful of new developers start at the agency where Rafael handles IT onboarding. He would like his onboarding script to ask each newcomer to join the agency's Claude API organization, and then to show him who has been asked so far.

The Claude API's invite endpoints handle both needs. Create Invite invites a user to join the organization by email, so the script makes this call for a new hire:

```
POST /v1/organizations/invites
```

List Invites lists the organization's invites, which gives Rafael his overview:

```
GET /v1/organizations/invites
```

The two operations sit on the same path, `/v1/organizations/invites`, and differ only in method. A `POST` issues an invitation to an email address, and a `GET` returns the invites that the organization has.